**Q: Capitec Pulse results. Any numbers?**

There are two, both reported in Anthropic's customer case study on Capitec. Call-center handling time fell by about 30% with Capitec Pulse, and client satisfaction rose by roughly 35%. Capitec Pulse is the South African bank's system for working out why a client is calling before the call connects, and it runs on Claude through Amazon Bedrock. Before it was introduced, clients who called were asked questions to establish the reason for the call. Both figures are given as approximations.